# Comparing the three types in the Claude API's beta Academy Enrollments

Three named types appear in the Academy Enrollments part of the Claude API's beta organization endpoints. Their names share the prefix `BetaAcademyEnrollment`, but they differ in shape.

| Type | Shape | Variants |
|---|---|---|
| `BetaAcademyEnrollment` | Object | Not a union |
| `BetaAcademyEnrollmentActor` | Defined as a single variant | One |
| `BetaAcademyEnrollmentStatus` | Union of alternatives | Four |

`BetaAcademyEnrollment` is the record itself. It is an object that stands for one member's record in one Claude Academy course, and such an enrollment shows how far that member has progressed in that course.

The other two types are defined by naming their variants, the concrete forms that a value of the type can take. The actor type has only one, which is a user actor:

```
BetaAcademyEnrollmentActor = BetaAcademyEnrollmentUserActor
```

The status type offers a choice among four:

```
BetaAcademyEnrollmentStatus = BetaAcademyEnrollmentEnrolledStatus or BetaAcademyEnrollmentInProgressStatus or BetaAcademyEnrollmentCompletedStatus or BetaAcademyEnrollmentWithdrawnStatus
```

The practical contrast between them lies in the number of cases. A developer handling a `BetaAcademyEnrollmentActor` value has one listed form to expect, `BetaAcademyEnrollmentUserActor`. A developer handling a `BetaAcademyEnrollmentStatus` value has four to tell apart: enrolled, in progress, completed and withdrawn. Logic that checks only for completed and in progress would leave both the enrolled and the withdrawn variants unhandled.